The catalog-listings skill in Anthropic's anthropics/commerce-agents repository allows Claude two origins for an attribute value: the listing record, and what the operator (the staff member using the merchant agent) said in the current conversation. It calls a value that is merely likely for the product type "a fabrication". When a value is unknown, Claude is to leave the field blank or ask, one line per open field, and propose the rest of the fix without waiting. A missing attribute may be filled from elsewhere in the record, as when a description that states the size supplies the size attribute.